Someone building a support, research or operations agent on Claude Managed Agents over MongoDB Atlas data can start from an example about a different subject. Replacing the collection and the tools is what adapts the design, while its overall shape stays as it is. The example to borrow from is the Claude Cookbook recipe "Fraud Review Agent with MongoDB Atlas and Claude Managed Agents", whose patterns apply beyond fraud review.